Message Batches API limits on Claude Platform come down to three numbers. One batch of asynchronous Messages API requests holds up to 100,000 requests or 256 MB. Its results remain available for 29 days, and the count starts when the batch is created, not when processing ends. Work larger than either size cap has to be divided among several batches.